# Design note: separating required from elective work in MCP authorization

**Scope of this note.** A team is adding authorization to a Model Context Protocol (MCP) client and server that communicate over an HTTP-based transport, following the specification dated 2026-07-28. The note divides the plan into work the specification mandates and work the team may elect.

**Mandated: the Security Considerations.** Any implementation of the authorization specification MUST meet its normative security requirements. The plan gives each covered area a review item:

- binding tokens to their audience and validating that audience
- token theft
- communication security
- protection of authorization codes
- mix-up attacks and confused deputy attacks
- open redirection
- security of Client ID Metadata Documents

**Elective: authorization extensions.** Authorization mechanisms beyond the core protocol are defined in extensions, which are optional, additive, composable and versioned independently. If the core flow does not cover a need, the team consults the list of supported extensions in the MCP Authorization Extensions repository (https://github.com/modelcontextprotocol/ext-auth).

Two of those properties affect the design directly.

*Composability.* Extensions are built as modules that cooperate without conflicts, and an implementation can adopt multiple extensions simultaneously. The configuration should therefore hold a set of adopted extensions, not a single value.

*Versioning.* An extension tracks the core MCP versioning cycle yet may move to independent versioning as needed. The team records a version for every adopted extension separately from the core protocol version, so that a difference between the two is visible during upgrades.

**Order of work.** The security review items gate the first release. Extension adoption is scheduled afterward, since it is a choice and adds to the core without altering it.